Not one call to Mythos 5.1 has succeeded for a screenwriting-notes app, although a colleague has reviewed the JSON twice and found nothing wrong. The Claude API returns `400 invalid_request_error` with this message:

```
In order to access this model, your organization or workspace must have data retention enabled.
```

The payload is not the cause. Fable 5/5.1/5.2 and Mythos 5/5.1/5.2 require 30 days of data retention. When the organization or workspace is set to zero data retention (ZDR), or to any period below 30 days, all requests to these models fail this way, including perfectly valid ones. ZDR is possible only if Anthropic expressly authorizes it. The first step is to check the retention configuration of both the organization and the workspace, and to debug the request body only after that.